Forward-only polling means asking the Compliance API Activity Feed only for what lies beyond a saved cursor, or beyond a `created_at.gte` value that advances with each run. For Security posture activities (type `org_security_control_attestation_updated`), this approach loses data. Any of these activities can become queryable after the feed's usual 1-minute indexing lag, and its `created_at` is then already in the past. The poller has moved beyond that time and never sees the activity. Re-reading a fixed look-back window on every run, and dropping activities already stored, catches such late arrivals.